"Draft an email to myself, but don't send it" is a useful prompt to give Claude once an admin has turned on the ability to create or send Microsoft 365 content. It asks for a real write action while keeping the risk low. Read and search tools work the same whether or not writing is enabled, so a request of this kind is the way to verify that the Microsoft 365 connector's write tools are active.